`skills/<name>/SKILL.md` defines a skill in Claude Code: a reusable prompt or capability that you invoke with `/name` or that is auto-invoked. A skill can be created at project scope, under the repository's `.claude/` directory, or at global scope, under `~/.claude/`. Files in `commands/*.md` are closely related. Each is a single-file prompt that uses the same mechanism as skills.